# An Observer That Does Not Act: The Code Modernization Live Pane

Code Modernization is a Claude Code plugin published in the GitHub repository anthropics/claude-plugins-official. It helps assess a legacy codebase, plan its move, rebuild it and prove that the new code behaves like the old. One early-access part of it, the live progress pane, draws the state of that work beside the transcript. The pane is designed to report and nothing more, and its documentation states the limits directly.

The first limit concerns execution. The pane shows a **Next** step, and its **put in prompt** button copies that command into the prompt box. The command stays there until a person presses Enter; the pane never runs one by itself.

The second concerns judgment. No model is called to fill the pane. The phases and approval in the brief are read from the file by pattern, and verdicts are taken from `VERIFICATION.json` as the script wrote them. Anything that cannot be read in that way appears as unknown and is not guessed.

Enforcement is the third. The pane only watches, so it neither blocks nor rewrites any edit or command. What keeps the legacy source read-only is the workspace's own permission rules, in which `Edit(/legacy/**)` is denied, as described under "Set it up so it runs smoothly" in the plugin README.

Two features that would go beyond watching are listed as not built. One is the cut-over console, a live diff of legacy-versus-modern traffic with automatic fallback. The other is approvals from a phone. The stated reason is the same for both: they need an environment that the repository cannot test.